Weekdays at 9am is written "0 9 * * 1-5" in a Claude Managed Agents deployment schedule. The five positions follow POSIX cron order: minute first, then hour, day-of-month, month, and finally day-of-week. That last field runs from 0 to 7, with Sunday represented by either end of the range. In the Anthropic Terraform provider, the `anthropic_beta_deployments` data source reports this string as `items.schedule.cron.expression`.